Late in a sprint, a contractor building a meeting kiosk for a hotel lobby adds a callback that belongs only to Windows builds, and it refuses to compile.

For WIN32-only methods of the Zoom Windows Meeting SDK, such as `onNotificationServiceStatus` in `IAuthServiceEvent`, the partner-built Zoom plugin's Virtual Method Implementation Guide (anthropics/knowledge-work-plugins) names one cause: a forgotten `#if defined(WIN32)` wrapper. The wrapper is a preprocessor condition, and the guide says to put it around the method in both the .h file and the .cpp file.

```cpp
// In .h file
#if defined(WIN32)
void onNotificationServiceStatus(SDKNotificationServiceStatus status, SDKNotificationServiceError error) override;
#endif

// In .cpp file
#if defined(WIN32)
void AuthServiceEventListener::onNotificationServiceStatus(SDKNotificationServiceStatus status, SDKNotificationServiceError error) {
    // Empty implementation is fine if you don't need this
}
#endif
```

The body may stay empty if the contractor has no use for the notification, but the method itself is still required.